**One model for a project, another for everyday chats**

Priya, a curriculum designer, prefers one Claude model for her textbook project and another for quick questions. A sticky note reminds her to check the model and its effort level before she types.

Claude Desktop v20.12914.0 (2026-12-31) changed projects on the user's computer in third-party (3P) deployments. The model picked in the message box on a project's page is remembered for new work in that project, and other chats keep theirs. Priya opens the textbook project's page, picks the model in the message box there, and new work in the project uses it.

The same version began keeping the Effort and Thinking choices for each model. When she moves between her two models, each has its own values.